**Which streamed refusals get the same treatment in every Claude SDK?**

*We have services in several languages. What streaming behavior of the refusal fallback middleware can I count on everywhere?*

Two cases are consistent across the Python, TypeScript, C#, Go, Java, PHP, and Ruby SDKs, which all have the client-side refusal fallback middleware (beta). Both depend on the credit token, a token that can accompany a refusal and that the middleware sends with its retry.

- A streamed refusal that has a credit token is retried on the next model in your fallback list.
- A refusal with no token that arrives partway through the stream is returned to your code.

The remaining case, a refusal with no token before any output, varies: Python, Go, and PHP retry it, and the other four SDKs return it.